Listing, reading, searching and summarizing documents, plus reading a live transcript, are the actions named by five tools in a Claude marketplace plugin that supplies public company data. On claude.com the tools appear under these identifiers:

```
list_documents
read_document
search_documents
get_document_summary
read_live_transcript
```

The plugin that lists this set of document and transcript tools is Quartr.